# Secrets compared with variables in a Long-Horizon Coding Agent fork

A new fork of the Long-Horizon Coding Agent demo, Anthropic's archived AWS re:Invent 2025 project in anthropics/riv2025-long-horizon-coding-agent-demo, needs two kinds of GitHub configuration on its target repository. The deployment checklist in LEARNINGS.md sets both after the repository has been created and all `.github/workflows/*.yml` files have been uploaded to it.

**Repository secrets** form the shorter list, with four entries:

- `AWS_ACCESS_KEY_ID`
- `AWS_SECRET_ACCESS_KEY`
- `AWS_AGENTCORE_ROLE_ARN`
- `GITHUB_TOKEN`, which is usually auto-provided

**Repository variables** are more numerous, and they differ in what they hold and where the values come from.

| Variable | Value |
|---|---|
| `AWS_REGION` | The target region, used by all 5 workflows |
| `AGENTCORE_AGENT_ID` | The AgentCore runtime ID |
| `AWS_ACCOUNT_ID` | The 12-digit AWS account number |
| `APP_CDK_STACK_NAME` | The CDK stack name for the generated app |
| `AUTHORIZED_APPROVERS` | Comma-separated GitHub usernames for rocket-reaction (🚀) approval |
| `SCREENSHOTS_BUCKET_NAME` | From the CDK stack outputs |
| `PREVIEWS_BUCKET_NAME` | From the CDK stack outputs |
| `PREVIEWS_CDN_DOMAIN` | From the CDK stack outputs |
| `PREVIEWS_DISTRIBUTION_ID` | From the CDK stack outputs |

The variables fall into three groups. Four of them identify the AWS deployment: its region, runtime, account and app stack. One, `AUTHORIZED_APPROVERS`, names people, listing the accounts whose 🚀 reaction approves an issue. The last four, for screenshots and previews, are copied from what the CDK stack outputs. The AgentCore role ARN is stored as a secret, while the account number and the runtime ID are stored as variables.